Anthropic's tool search tool gives Claude a way to look through a large tool catalog and pull in only the definitions that a request needs. It is reached through the Messages API, at the `/v1/messages` endpoint, and it is available on every model. Managed Agents is the exception on the API side: tool search is not available there.